Getting from a new setup of Windsor.ai for YouTube & Video to a first answer in Claude involves a few steps. Among them, the user signs in to the Windsor.ai video MCP server and connects a YouTube channel or follows public YouTube channels. The plugin includes a component for this setup work, named video-get-started.